Private addresses need extra handling before agents on a self-hosted Claude Managed Agents server can use a Git host. Where another party runs the DNS records for the hostname, refer to the host by IP address, both in `git.allowed_hostnames` and in the URLs of the repositories you attach. Where the records are yours, keep the hostname in `git.allowed_hostnames` and add a second entry for it, with no port number, under `git.private_hostnames` in the same settings file.